**Do I really need Git to use the Code tab on Windows?**

*I remember Claude Desktop demanding Git before it would start any local session, so I figured it's mandatory.*

That was the behavior of older Windows builds. Claude Desktop versions before 1.49585.0 asked for Git before starting any local session. If you get that prompt and you aren't using worktrees, update the app.

Git is required for Code tab sessions that run in their own worktree, which is how Desktop isolates a session. When "Git is required" appears, install Git from git-scm.com/downloads, or Git for Windows from git-scm.com/downloads/win on Windows, and try again.